# Timeline of a Mid-Session Join in the Zoom Video SDK for Web

Consider a session already under way. Ana has her camera on, Ben has his off, and Chen now joins through an app built on the Zoom Video SDK for Web. The steps follow the pattern in the Zoom plugin's Video SDK Web reference.

**At join.** Chen's app does not yet show Ana. Videos of people already present are not rendered automatically, so the app must attach them manually with `attachVideo()`, not `renderVideo()`.

**About 500 ms later.** After a short delay the app calls `client.getAllUser()`. Every returned participant carries `userId` (a unique ID), `displayName`, the booleans `bVideoOn` (video enabled) and `muted` (audio muted), and `audio`, whose value is `''`, `'computer'` or `'phone'`.

```javascript
const renderExistingVideos = async () => {
  await new Promise(resolve => setTimeout(resolve, 500));

  const stream = client.getMediaStream();
  const users = client.getAllUser();
  const currentUserId = client.getCurrentUserInfo().userId;

  for (const user of users) {
    if (user.bVideoOn && user.userId !== currentUserId) {
      const element = await stream.attachVideo(user.userId, VideoQuality.Video_360P);
      document.getElementById(`video-${user.userId}`).appendChild(element);
    }
  }
};
```

The loop attaches Ana at 360p in her own container. Ben is skipped because his `bVideoOn` is false, and Chen is skipped because his ID matches `client.getCurrentUserInfo().userId`.

**Dana joins afterward.** The `user-added` event fires. Its handler calls `client.getAllUser()` and renders users with `bVideoOn === true`.

**Ana leaves.** The `user-removed` event fires with her `userId` in the payload, and the handler cleans up her video element by calling `stream.detachVideo(userId)`.